**Q: What's the difference between `if` and `override` on a Claude Approvals rule? They both look like conditions to me.**

A: Both involve conditions, but they act on different things. In `.claude/approvals.yml`, a rule's `verdict` is a map that sets what Claude does and who has to approve. `if` is a condition on the whole rule: the rule applies only while it is true, and it defaults to `true`. `override` is a list of other verdicts, each under a condition of its own.

```yaml
  - purpose: "Two people, or one when Claude's review passes."
    paths: ["**"]
    verdict: { claude: comments, seats: 2 }
    override:
      - { if: "claude/code_review = pass", verdict: { claude: approves, seats: 1 } }
```

This rule has no rule-level `if`, so it always applies. While `claude/code_review` reads `pass`, one person is enough and Claude can approve.